A developer may need to research many sources at once, get through more reading than one agent's context should hold, or split duties among specialists with small, focused prompts and tool sets. All three needs point to the same Claude Managed Agents feature: the multiagent session, available in beta. There, a coordinator agent hands pieces to subagents working in their own threads, which avoids loading one agent with all the reading and all the tools.